@quickdesign/cli v0.2, marked complete on the README roadmap of QuickDesign's command-line interface, added four commands. `video` covers Sora 2, Kling, Seedance 2.0 including reference-to-video (r2v), UGC and upscaling. `brand` provides a website scraper and Brand DNA extraction streamed over SSE. `ad-creator` makes a single concept ad or an Advantage+ batch. `design` lists, gets, deletes and downloads saved designs directly through PostgREST.